`/code-review ultra <PR#>` and `claude ultrareview <PR#>` had no GitHub access check before launch in Claude Code versions earlier than v2.1.248. Those versions didn't verify in advance that a GitHub account was connected to your Claude account, or that the connected account could read the pull request's repository. From v2.1.248, Claude Code checks both before creating the cloud session for the ultrareview and refuses the launch when either check fails.